`max_workflow_runs_error` is the `error.type` that Claude Managed Agents (beta) uses when an agent tries to start a dynamic workflow run while the session is at its open-run limit. By default that limit is 10 runs open at once, and idle runs count. The start is refused: the agent's tool call gets an error and no run is created. A `workflow_run.error` event reports the refusal with `workflow_run_id: null`. Runs over a session's whole life have no limit.